`cmek_key_disabled`, returned with status `400` for a delete of a library-marketplace plugin, tells the caller that the Plugins API left the plugin in place. The library marketplace is the marketplace created by a Claude Enterprise organization's first upload. Before one of its plugins can be removed, the plugin's skills have to be withdrawn from claude.ai, and that step needs the organization's customer-managed encryption key. The same delete can also return `503` while the key is unavailable.